A ceramicist named Odile has started using AI tools to draft product descriptions and sketch glaze patterns, and she keeps feeling that something about her work is shifting, though she cannot say what. She has no vocabulary for what her pots are supposed to give people.

Claude Academy's course AI Fluency for Creative Work offers one. The first analytical tool the course introduces is the Creative Value Lens, which names three kinds of value that creative work produces: Creative Expression, Human Connection, and Distinctiveness. A 10-minute video in the lesson examines each dimension, how the three interact, and how authenticity relates to the value of creative work. Odile can watch that video and then hold any bowl or vase against the three names, which turns her vague unease into three separate questions about the piece.